**My App Engine app needs its Google identity token for Claude API federation. Which URL and header do I use, and must the token be created in advance?**

Nothing is created ahead of time. The Google Cloud metadata server returns a signed identity token on demand for the service account attached to the workload. Send this request from inside the workload:

```text
GET http://metadata.google.internal/computeMetadata/v1/instance/service-accounts/default/identity?audience=https://api.anthropic.com&format=full
Metadata-Flavor: Google
```

The second line is the header that goes with the request. The `audience` parameter carries the value you register with Anthropic, and `format=full` adds the `email` claim. The same URL serves Cloud Run, Cloud Functions, Compute Engine, and GKE with Workload Identity. Your app then exchanges the token for a short-lived Claude API access token through Workload Identity Federation.